A dog groomer spends a modest amount each month on social ads. Last fortnight her bookings from those ads dipped, and a friend told her to shut everything off. She wants to know whether the dip means anything.

Anthropic's Small Business plugin has an ad-manager skill with a diagnostics reference written for this kind of question. The file is `small-business/skills/ad-manager/reference/diagnostics.md` in the GitHub repository anthropics/knowledge-work-plugins. It describes its purpose as "How to read an ad account without fooling yourself," and it covers three things: cutoffs, minimum data volumes, and what each signal actually means.

Its starting position applies directly to the groomer. Small accounts produce noisy numbers, and in the reference's words, "Most bad ad advice is a two-week swing read as a trend." Her friend's advice rests on exactly such a swing, so the first thing to check is whether she has enough data to conclude anything.